**`organization_id` limits by key type**

On the Claude API's Get Connector Request endpoint, `organization_id` can name a child organization only for a `read:compliance_org_data` or `read:org_audit` key created for all of a parent organization's linked organizations. Every other key may pass only the ID of its own organization, and naming a different one returns a 404. The parameter is optional with one exception: a key that has no organization of its own must always pass it. The endpoint belongs to the beta Connectors API, available to Claude Enterprise organizations only.